Administrator Yolanda installs her company's deployment plugin in Claude Code. It relies on a helper published in a different catalog, and she expected the helper to come along automatically. Instead she gets:

```text
Dependency "<dep>" (required by <plugin>) is in marketplace "<marketplace>", which is not in the allowlist
```

Marketplaces are the catalogs Claude Code installs plugins from. Cross-marketplace resolution, meaning installing a dependency out of a marketplace other than the plugin's own, is off by default. That is why Claude Code didn't fetch the helper for her.

The fix is to install the dependency herself in the shell, and the scope has to match. She passes the same `--scope` that she is installing the deployment plugin at:

```shell
claude plugin install <dep>@<marketplace> --scope <scope>
```

With the helper in place at that scope, she retries the deployment plugin's install.